The matter-workspace skill belongs to the ip-legal plugin, also called the IP Counsel Plugin, in Anthropic's claude-for-legal GitHub repository. It manages matter workspaces, and each workspace keeps one client's or engagement's context separate from every other. The skill is intended for multi-client private practice, meaning solo, small-firm and large-firm practitioners, where context from one matter must not leak into another. It is also used when a substantive skill needs to know which matter it is working in.